**Q: Planning next year's upgrades for our Claude deployments on Microsoft Foundry. Will end-of-life dates always match Anthropic's, and what do "Deprecated" and "Retired" officially mean?**

Anthropic's Model deprecations page answers most of this. It defines the lifecycle terms, Deprecated and Retired among them, and its dates apply to Claude models on Microsoft Foundry.

The match is not guaranteed for every model, though. Where Foundry has its own date for a model, that date is given in Deprecation history. For each model you deploy, read the date on Model deprecations and then check Deprecation history for a Foundry-specific one. Claude Opus 4.5 (`claude-opus-4-5`) is marked deprecated on Foundry, so review it first if you run it.